Parking-garage operators get occupancy forecasts from a service whose Python, written by Claude, is meant to call a sensor-lookup tool from inside the sandbox. A developer tests the flow on `claude-haiku-4-5-20251001`, sees the request go through, and marks the model as compatible. Acceptance is misleading here. Claude Haiku 4.5 accepts the code execution tool types `code_execution_20260120` and `code_execution_20260521` on the Claude API, but both behave like `code_execution_20250825` on it, which means Bash commands and file operations. The model has no programmatic tool calling, the feature that lets sandbox code call the request's other tools. REPL state persistence depends on that feature and is missing too. Before choosing another model, the developer can read the top-level `capabilities.code_execution` value from the Models API, which reports whether sandbox code can call other tools.